Kwame added his server to Claude by URL and asked for his ticketing panel. Nothing asked his permission to show the ticket site, and the panel opened without it.

A server added that way is a custom connector, and its MCP App can embed a site only after the user allows the origin. Claude lists the origins in one of two places: the approval request for the tool that opens the view (the rendered panel), or a review opened from a line beside the view. With no approval request listing them, Kwame uses the review.

Each allowed origin then appears in `app.getHostCapabilities()?.sandbox?.csp?.frameDomains`, but a view that opened before he allowed them receives an empty list. If Claude asks in neither place, his organization may lack access: embedded sites for custom connectors are limited to some organizations and aren't in every conversation.